**Why `node` runs version 22 in a cloud session**

A plain `node` command in a Claude Code cloud session runs Node.js 22, because 22 is the default of the two pre-installed versions. When a project needs 24, have Claude place `/opt/node24/bin` at the front of `PATH`, and do so within the same command as `node`. For JavaScript packages, the session offers npm, yarn, pnpm, and bun, though package fetching with bun has known proxy compatibility issues. The tools eslint, prettier, and chromedriver are also on the VM.